Devon maintains a nightly job that syncs employee spending caps from a spreadsheet into his company's Claude Enterprise organization. Worried about duplicates, he started writing a step that checks whether a cap already exists before creating one.

That check is unnecessary with Set Spend Limit, the beta Claude API method at `POST /v1/organizations/spend_limits`. The method is an upsert keyed on the pair (scope, period), where scope is what the limit applies to and period is daily, weekly or monthly. If a limit already exists for that pair, the new request overwrites it in place.

So when a member has a monthly limit of `"50000"` ($500.00) and Devon's job sends `"80000"` for the same `user_id` with `"period": "monthly"`, the existing monthly limit becomes $800.00. A weekly limit for that member is a different pair, so the monthly request does not overwrite it.